**`deleteUser` helper (Zoom plugin)**

`deleteUser(userId, accessToken)` is a helper in the Zoom plugin's "User and Meeting Creation Chain" guide, found in the anthropics/knowledge-work-plugins repository. It removes a Zoom user with an HTTP DELETE request to `https://api.zoom.us/v2/users/{userId}?action=delete`. The OAuth access token travels in an `Authorization: Bearer <accessToken>` header. The guide's rollback example calls this helper to remove a newly created user after meeting creation fails.

```javascript
async function deleteUser(userId, accessToken) {
  await axios.delete(
    `https://api.zoom.us/v2/users/${userId}?action=delete`,
    {
      headers: { 'Authorization': `Bearer ${accessToken}` }
    }
  );
}
```